A metric that falls significantly below target is labeled Off track, one that is below target but still within acceptable range is At risk, and one that meets or exceeds its target is On track. These labels fill the final column, Status, of a table whose other columns are Metric, This Period, Prior Period, Change and Target. Anthropic's Marketing plugin calls this table the Key Metrics Dashboard, the second part of a report from its `performance-report` skill.